**A deploy script that marks "live" on push**

An advertising agency keeps its organization-owned brand-voice plugin in Git. After each sync, a script asks the Plugins API for the newest version and records it as live in the agency's deployment log. Lately, copywriters still had the previous version at times when the log said otherwise.

A change from December 18, 2026 explains the gap. Git-synced updates to organization-owned plugins can wait for their content scan, and during that wait members keep the version they have. The newest version and the served version, meaning the one members actually get, can therefore differ.

The fix is to update the script so that it logs the served version and stops treating the newest one as served. The change was set to reach organizations gradually, so scripts that haven't shown the mismatch yet need the same update.